**`fdrl_...` in a tunnel deployment**

`fdrl_...` is the format of a federation rule ID, which an MCP tunnel deployment with programmatic access needs in addition to the tunnel ID and domain. The rule is org-level and is not stored on the tunnel, so look for it on the **Rules** tab of the Workload identity page in the Claude Console. The same deployment needs the organization ID, a UUID shown on the Organization page. MCP tunnels on Claude Platform are in research preview.